**Q: How do I tell the Claude API which API version my request is meant for? I looked through the body parameters of `POST /v1/messages` and was expecting a version field there.**

The version goes in a header. When you create a message with the Claude Messages API at `POST /v1/messages`, the `anthropic-version` header selects the version of the Claude API that you want to use. Its value is a string, and the header is optional for this endpoint. It sits alongside the endpoint's other optional request headers, `anthropic-user-profile-id` and `anthropic-workspace-id`, while parameters such as `max_tokens` and `messages` belong in the request body.